Before lunch, Kwame sent Claude nine tasks for a lint cleanup across his team's services. He's back with fifteen minutes until a meeting and wants to know which jobs are stuck on a question for him without opening each one.

The Overview pane of his Claude Code project answers that. Projects are in public beta on Pro, Max, Ultra, Team, and Enterprise plans, and each project runs its tasks in threads, which are separate worker sessions. Overview shows all of the threads at once and which ones need him. It lists them by state, such as ready for review, waiting on you, and working.

Kwame answers the threads under **Waiting on you** first, then reviews the pull requests from those that are ready for review and leaves the working ones running.